**Our teams already use tools like Notion and Figma. I assume we'd need developers to build something before Claude's partner skills work company-wide?**

No custom development is needed. The Claude skills directory at claude.com/connectors holds partner-built skills from Notion, Canva, Figma, Atlassian and others, each one a repeatable workflow for Claude. Admins can provision these partner skills across their organization, which Anthropic says gives teams immediate access to workflows for tools they already use. Central provisioning is done through Admin Settings by admins on the Claude Team and Enterprise plans, and it was announced on December 18, 2025.